A data science team running distributed workloads in Domino may need to choose among Apache Spark, Ray, and Dask, configure a cluster, work with on-demand clusters, or use PySpark. The Domino Data Lab plugin for Claude has one component for all of these subjects. On the plugin's Claude marketplace listing, it appears under the name `domino-distributed-computing`.